Half of an engineering manager's team refers to their big initiative by its codename, and the other half uses a casual phrase. He asks Claude to remember the project and wants both names to work later. Anthropic's productivity plugin handles this through its memory-management skill, which tells Claude to create or update `memory/projects/{name}.md`, the file that holds the project's details. If the project is current, Claude also lists it under Active Projects in `CLAUDE.md`, the short working-memory file consulted first. The skill further tells Claude to capture codenames and informal names, so that either one can be decoded in a later request. Its made-up sample, a database migration, stores both:

```markdown
# Project Phoenix

**Codename:** Phoenix
**Also called:** "the migration"
**Status:** Active, launching Q2
```